A researcher typed a missing access token into a settings file on her new laptop, saved it, and later found her edit gone. She had left the app running. In Claude Desktop on third-party (3P), an open app can overwrite changes to the config file that holds local MCP servers. To enter environment variable values or change a path for servers that came in with an import, she follows this order:

1. Open **Settings > Developer** and click **Edit config** to find the file. Where Settings has no **Developer** page, open **Settings > Desktop app**, click **Manage** next to **Extensions**, and click **Edit config** under **Local MCP servers**.
2. Quit Claude Desktop.
3. Edit the file in a text editor and save it.
4. Open Claude Desktop again.